**How to Confirm That Fine-Grained Tool Streaming Fits a Planned Deployment**

Before building a live preview of a long tool argument, such as a generated file, run through these steps. They concern fine-grained tool streaming on Claude Platform, which sends tool input to your client as Claude produces it, without server-side buffering or JSON validation.

1. **Find your platform.** The Claude API is one of seven options. The others are Amazon Bedrock, Amazon Bedrock (bedrock-runtime), Claude Platform on AWS, Microsoft Foundry, and Claude Models on Google Cloud, which counts twice because the Anthropic managed and Google managed offerings both support the feature. All of them provide it through the Messages API.
2. **Skip the model search.** No model is singled out for this feature. It is available on every model, on each platform named above.
3. **Record the zero data retention (ZDR) condition.** On `/v1/messages` the ZDR status is Eligible, and restrictions apply to Covered Models. Support on every model does not remove those restrictions.
4. **Mark the tools.** Add the field to each user-defined tool that needs early fragments, and enable streaming on the request:

```json
{
  "name": "write_file",
  "description": "Write text to a file",
  "eager_input_streaming": true,
  "input_schema": {
    "type": "object",
    "properties": {"body": {"type": "string"}},
    "required": ["body"]
  }
}
```

5. **Plan for bad input.** The fragments are unvalidated, and a `max_tokens` stop can truncate a parameter. Accumulate the fragments, guard the parse, and check the stop reason.